RFC 7636 is the specification that PKCE follows, as stated in the PKCE guide of the Zoom plugin's OAuth skill. It can be read at https://datatracker.ietf.org/doc/html/rfc7636. PKCE stands for Proof Key for Code Exchange and is a security extension to OAuth 2.0 for public clients that cannot securely store a client secret. The Zoom plugin is a partner-built Claude plugin in Anthropic's knowledge-work-plugins GitHub repository.